**Troubleshooting async tools on the Claude Messages API: the late result goes unused**

With async tools, a slow call first gets a `tool_result` with `status: "running"`. A late result is a further `tool_result` for the same `tool_use_id`, sent when output is ready. `wait` is the tool that Claude calls when it has nothing to do until a result arrives.

**Claude calls `wait` after the job is finished.** Check how you closed the call. If the last output went out in a running result and you then sent a `completed` result with no `content`, the API accepted it, but Claude might be waiting for more. Give the final result a short statement:

```json
{
  "type": "tool_result",
  "tool_use_id": "toolu_01",
  "content": "Job 12 has finished."
}
```

A final result doesn't need a `status`.

**Claude Haiku 5.5 answers the user and ignores the result.** This model overlooks a late result more often when the message also holds the user's text. The usual layout, result first and text second in one message, should be split for it: send the result alone, wait for Claude's response, and then send what the user wrote. If no result was ready when the user wrote, nothing needs splitting, since the message goes out normally and the call keeps running.

**Claude runs the same tool a second time.** This is rare, but Claude can repeat the call and leave the late result unused. When a rerun would cost money or change something, make the tool safe to call twice. It can return the job already in progress or its stored result, without starting the work again.